**We manage everything as code. Is the Console mandatory for AWS federation?**

*I heard the Claude setup for AWS Workload Identity Federation is a click-through wizard. Our platform team avoids manual steps. Any alternative?*

The wizard is one of two routes. You can send the federation issuer, service account, and federation rule to the Admin API instead, and the values are identical either way.

If someone does prefer the UI, it's on the Workload identity page of the Claude Console at `platform.claude.com/keys/workload-identity`. Click **Connect workload**, pick the **AWS** tile, and the wizard takes you through registering the issuer, creating the service account, and creating the rule. Since both routes take the same settings, such as the STS issuer URL and the role ARN, your team can prepare them once.